An online furniture retailer runs a catalog agent on Managed Agents. The developer repeats the same product-description rules at the start of every session, even though the team already maintains its workflow guidance in GitHub.

Agent Skills remove the repetition. A Skill packages instructions, metadata and optional resources such as scripts and templates, and Claude uses it automatically when relevant. Managed Agents offers two ways to supply Skills. The developer can attach them in the agent's `skills` array, or load them from a GitHub repository mounted on the session. Since this team works in GitHub, it can write the rules as a Skill, with the required `SKILL.md` file, and mount that repository. The Messages API uses a different field, `container.skills`, together with the code execution tool.